**Worked example: predicting Claude Code behavior from a launch command**

A developer runs Claude Code 2.1.312 on Bedrock. The model is given as an inference profile ARN that fronts Sonnet, which is a name Claude Code doesn't recognize. The launch line is:

```bash
CLAUDE_CODE_SIMPLE_SYSTEM_PROMPT=0 \
CLAUDE_CODE_DISABLE_REFUSAL_FALLBACK=1 \
claude
```

*Which system prompt is used?* The full one. Release 2.1.312 (October 27, 2026) made the shorter prompt apply to unrecognized names on Bedrock, Vertex, Foundry and Mantle, even with Sonnet or Haiku behind the name. Without the first variable, this ARN would get the shorter prompt.

*What happens after a flagged message?* No automatic model switch takes place. That release widened the switches to include unrecognized names such as custom deployment names, and the second variable disables them.

Now suppose the developer also sets `CLAUDE_CODE_AUTO_COMPACT_WINDOW`, the window for automatic compaction (summarizing a long conversation), and defines two subagents. One has a smaller `autoCompactWindow` and the other a larger one.

*Which subagent's value matters?* Only the smaller. In 2.1.312 a subagent's value became able to lower the variable's window, having had no effect on it earlier. It never raises the window.

Finally, compaction is turned off, and a teammate tries to reverse that by changing `DISABLE_COMPACT` in a settings file.

*Does compaction return?* It does not. Release 2.1.311 (October 26, 2026) limited `DISABLE_COMPACT` in settings files, and in a mod's `$.env.set`, to turning compaction off.